JSON-RPC, the base protocol of the Model Context Protocol (MCP), also carries the messages between a UI and its host in MCP Apps. SEP-1865, created on 2025-11-21, chose it over a custom protocol for two reasons. First, it reuses existing MCP infrastructure, including type definitions and SDKs. Second, JSON-RPC offers advanced capabilities such as timeouts and errors. The host here is the application that renders a server's interface in an iframe. SEP-1865 has Final status and describes the design as accepted, without later protocol changes.